Custom visuals are diagrams, charts and simple interactive elements that Claude builds from scratch for a user's question. They fill the gaps when no connector interface fits what the user is asking for. If a connected service offers an interactive interface that handles the request, like an MCP app, Claude uses that interface. MCP Apps is the open-source extension to the Model Context Protocol that powers such interactive apps.